**Q: I thought all the Managed Agents delta streaming landed in one Go SDK release. I'm on 1.55.0 and can't find it for threads. What am I missing?**

It came in two releases. Version 1.55.0 of the Anthropic Go SDK (anthropic-sdk-go), released 2026-06-30, added event delta streaming for Claude Managed Agents, plus agent overrides, reverse pagination, vault credential injection scoping, and agent and deployment webhook events. Threads delta streaming arrived in version 1.59.0 (2026-07-22), along with model effort and initial session events. Upgrading from 1.55.0 to 1.59.0 also takes you past 1.57.0 (2026-07-10), in which the SDK's tools began gating session tool calls on `evaluated_permission`.